**Trying agent memory on your own sessions**

One week of recent sessions is the suggested material for trying Dreaming, the batch job that distills transcripts, on your own Claude Managed Agent. Before running it, create a memory store and attach it to the agent. Documentation for Dreaming is at platform.claude.com/docs/en/managed-agents/dreaming, and memory stores are covered at platform.claude.com/docs/en/managed-agents/memory. This exercise and both links come from the "Take it home" part of Anthropic's Code with Claude 2026 workshop "Agents that remember."